Suppose a Claude Managed Agents agent declares a custom tool called `run_tests`, and you want the TypeScript SDK's session tool runner to execute it. The runner needs a definition under that exact name, along with a description, an input schema written with `z` from `zod/v4`, and an async function that does the work. The helper that bundles these four parts is `betaZodTool`.

```typescript
import { z } from "zod/v4";
import { betaZodTool } from "@anthropic-ai/sdk/helpers/beta/zod";

const runTests = betaZodTool({
  name: "run_tests",
  description: "Run the test suite",
  inputSchema: z.object({ test_path: z.string() }),
  run: async () => "All 42 tests passed.",
});
const runner = client.beta.sessions.events.toolRunner(session.id, { tools: [runTests], maxIdleMs: 0 });
```